To make a subagent behave as a tool with a checked output, the v1 variant of the support-desk example in anthropics/single-agent-loop-kit starts the subagent in a fresh context. Two prompts go in: the one that belongs to the subagent, and `prompts/subagent_response.md`. What comes back is validated against a schema, `app/subagent_response.schema.json`. The function that carries out these steps sits in `app/subagents.py` under the name `run_subagent_as_tool`.